Owners of a dishwasher brand ask an in-app helper about error codes. For months its developer has coaxed JSON out of Claude by typing the opening `{` of the reply in advance, and now wants dependable JSON with references back to the manual as well.

For dependable JSON, the Claude API offers structured outputs: a schema passed in `output_config.format`. Two things cannot accompany it. Message prefilling, the pre-typed `{` trick, is incompatible and should be removed, since the schema now controls the format. Citations, the feature that supplies source references, are incompatible too, and combining them with structured outputs returns a 400 error. A given request can have one or the other.

Web search is a partial exception. On Claude Opus 5.6 and Claude Sonnet 5.6 it works alongside structured outputs, but the resulting JSON carries no citations.